**Q: Log says `the server does not offer the upgrade`. Upgrade of what? Do I need a newer Managed Agents release?**

A new release isn't the fix. On a self-hosted Claude Managed Agents server, this is a mail error, and "the server" in the message is your mail server. The upgrade it refers to is STARTTLS, which switches a mail connection to TLS after it opens. Point your settings at a mail server, or a port, that offers STARTTLS, and then restart the Managed Agents server.

Don't move to port 465 to get around it. That value triggers its own error, `mail.port: 465 is a port for TLS from the first byte`, whose fix is port `587`.